Can an application swap out an agent's system prompt in the middle of a Claude Managed Agents session? It cannot, because the top-level prompt comes from the `system` field of the agent definition and is fixed for the session's lifetime. What an application can do is append to the session's system context. The extra privileged context enters as a `role: "system"` turn alongside the original prompt, and the event that does this, on primary models that support it, is `system.message`.